# Upgrade-related settings, arranged by the file that holds them

Operators of self-hosted Claude Managed Agents meet a few settings only at upgrade time. They are grouped here by location.

## Server values file (Kubernetes)

`earlierNames` concerns deployments whose first installation was release 0.15.0 or earlier, when the name in use was `cma-onprem` and not yet `cma-server`. A value of `true` makes the objects retain those earlier names across all upgrades. The `cma-server` namespace and the `cma-server-image` image fall outside its reach.

`migrate.grantTo` concerns deployments that run migrations under a separate database role. Its value is the role that the servers use, since they need privileges on new tables in order to start. This step belongs to every upgrade.

## Sandbox values files (Kubernetes)

On a deployment first installed at 0.15.0 or earlier, each file with `egress.mode: gateway` must name the server's two Services. Omitting them makes `helm upgrade` fail. The right pair depends on `earlierNames`:

| Key under `egress.gateway` | `earlierNames: true` | `earlierNames: false` |
| --- | --- | --- |
| `serverService` | `cma-onprem` | `cma-server` |
| `serverEgressService` | `cma-onprem-egress` | `cma-server-egress` |

Written out for the `true` case:

```yaml
egress:
  gateway:
    serverService: cma-onprem
    serverEgressService: cma-onprem-egress
```

## `compose.config.yaml` (Docker Compose)

`store.migrate_grant_to` does for Docker Compose what `migrate.grantTo` does for Kubernetes. Set it to the servers' role whenever a separate role performs the migrations.